**I copied the user messages out of our requests to use as eval inputs for a Claude assistant. Am I missing anything?**

Possibly quite a lot. Ask what one request into this flow carries besides the user's text. The things to check for are:

- attached files or images
- user metadata or a profile
- summarized memory of prior conversations
- a container image or workspace for an agent to run in

The answer defines what an eval "input" is for this flow. If the assistant receives a user profile and a memory summary with every message, each case has to include them too. If it really consumes only the text, your copied messages are complete inputs.